The `cache_control` argument in the Anthropic Python SDK offers one way to start with prompt caching. Passed to `client.messages.create` as `{"type": "ephemeral"}` at the top level, it enables automatic caching, which caches all content through the last cacheable block. The final line prints the response's usage as JSON.

```python
client = anthropic.Anthropic()

response = client.messages.create(
    model="claude-opus-5-6",
    max_tokens=1024,
    cache_control={"type": "ephemeral"},
    system="You review short stories and comment on plot and pacing.",
    messages=[{"role": "user", "content": "What makes an opening scene effective?"}],
)
print(response.usage.model_dump_json())
```